`references/iframe-sandbox.md` is a reference file of the `build-mcp-app` skill in the `mcp-server-dev` plugin (anthropics/claude-plugins-official). It covers four subjects for MCP app widgets, the interactive components an MCP server renders inline in chat: CSP and sandbox constraints, the bundle-inlining pattern, image handling and host theming. The skill's testing advice on CSP debugging points readers to this file.